**Q: Changing which tab is current in Claude Messages API browser tools: how?**

Call `switch_tab`. Its input, `BrowserSwitchTabInput`, has a single field, `tab_id`, a required string identifying the tab to switch to. The call makes that tab the active tab. In the browser toolset, the active tab is the one that actions apply to when they carry no `tab_id` of their own, so later calls to tools like `scroll` or `get_page_text` without a `tab_id` act on the newly selected tab. Unlike those tools, where `tab_id` is optional, `switch_tab` always needs it. The `list_tabs` tool reports each open tab's tab_id.